**What URL do I hit to see a worker agent's words while it's still writing them?**

Use the worker's thread stream and add the `event_deltas[]` parameter, the same one that the session-level stream accepts. For a Claude Managed Agents multiagent session (beta header `managed-agents-2026-04-01`):

```
GET /v1/sessions/{sid}/threads/{tid}/stream?event_deltas%5B%5D=agent.message
```

Here `{sid}` is the session id, `{tid}` is the id of the subagent's thread, and `%5B%5D` is the URL-encoded form of `[]`. With this opt-in, the stream delivers previews of the subagent's text as the model generates it.

Previews cover plain assistant text only. A subagent's reply to its coordinator is not plain assistant text in this sense: it travels as `agent.thread_message_sent` and is never previewed.